The dashboard for a podcast-transcript editing agent shows zero live workers, although the developer has started a process on the host. The number comes from `workers_polling`, which counts self-hosted Claude Managed Agents (beta) workers that polled in the last 30 seconds. In Python, run from operations tooling outside the worker host with the organization API key:

```python
import os

import anthropic

client = anthropic.Anthropic()

stats = client.beta.environments.work.stats(os.environ["ANTHROPIC_ENVIRONMENT_ID"])
print(stats.workers_polling)
```

If it stays at 0, check each case that applies. A worker that uses an environment key needs both `ANTHROPIC_ENVIRONMENT_KEY` and `ANTHROPIC_ENVIRONMENT_ID` set on its host. A worker that you wrote yourself must send the `Anthropic-Worker-ID` header when it polls for work. The count includes only workers that send this header, so a custom worker without it is left out.